Child threads, meaning all threads other than the primary one, are capped at 25 at a time in a Claude Managed Agents (beta) session. Going idle does not release a place; only archiving the thread does. Three kinds of thread stay outside the count: the primary thread, advisor consultation threads, and the threads that belong to a workflow run.